**Combined testing and configuration search**

Combined testing is the second stage when several latency changes are tried on a Claude API workload. In the first stage, each change runs by itself against the current setup. The ones that helped are then run together, since the effects of separate changes don't simply add up. A search over configurations is the better fit in two situations: when many levers (possible latency changes) compete, and when model and effort are among the things being varied.